# Getting the remote Microsoft 365 connector working on user devices

The remote Microsoft 365 connector is an Anthropic-hosted service that lets Claude Desktop on 3P work with an organization's Outlook, OneDrive, SharePoint, and Teams data. Use these steps to take it from a prepared configuration to working users.

**1. Open two hosts.** On top of the base egress hosts that Claude Desktop already requires, allow outbound HTTPS to:

| Host | Why |
| - | - |
| `login.microsoftonline.com` | Microsoft Entra sign-in |
| `microsoft365.mcp.claude.com` | The connector service; use your deployment's hostname if it differs |

No rule for `graph.microsoft.com` is needed on user devices. The connector service makes the Microsoft Graph calls from Anthropic's infrastructure.

**2. Check application-level filtering.** A firewall or secure web gateway that filters by application can identify the connection as Model Context Protocol (MCP) traffic and block it although the host is allowed. On such equipment, add a rule that permits MCP traffic to the connector service's host.

**3. Have each user sign in.** With the configuration deployed, every user opens **Plugins** in Claude Desktop, finds Microsoft 365 under **From your organization**, and selects **Add**. Their browser shows your tenant's sign-in page. After they consent, the connector is ready in conversations.

**4. Know what decides write access.** Claude can perform a write action for a user once the matching write scope is approved for that user on the Anthropic connector app. To find that app, open **Enterprise applications** in the Microsoft Entra admin center and look for **M365 MCP Server for Claude**.